On the evening before a trade conference, an events app writes a personal agenda for every attendee in one burst. The burst has always fit comfortably on Claude Opus 5.5, so the team plans to point the same job at Claude Fable 5.2 without a second look.

That headroom doesn't transfer. On Claude Platform, Claude Fable 5.2 has a rate limit of its own, separate from the one for Claude Opus 5.5, and its token limits are lower at each tier. A workload that stays inside the limits on `claude-opus-5-5` may exceed them on `claude-fable-5-2`, even though the organization's tier is the same.

The team should check its Claude Fable 5.2 rate limits and compare them with the burst's token volume before moving production traffic. If the burst is too large, the app can spread the agendas over more of the evening.